**Q: Why do some Claude Platform features ask for a special header while the ordinary API doesn't?**

Those features haven't joined the standard API yet. A beta header is the mechanism Claude Platform uses to give developers access to experimental features and new model capabilities before they become part of the standard API. When a feature lists a required beta header, you need that header to use it.

Dynamic workflows in Claude Managed Agents are a concrete case. The feature lets an agent write a program that runs many agents and combines their results. It is in beta on every model, and its required beta header is `managed-agents-2026-04-01`.